A journalist writing about small software shops needed two numbers by company size: how many teams use AI helpers throughout building software, and how many avoid them altogether.

Both appear in the survey table on coding in Anthropic's 2026 State of AI Agents Report. Use of coding agents across the software development lifecycle (SDLC) stood at 73% for startups and SMBs (small and mid-sized businesses), 86% for mid-market companies and 91% for enterprises, with 86% overall. On the other side, 14% of organizations said they used no AI agents at all, for coding or anything else. That share was 27% among startups and SMBs, 15% among mid-market companies and 9% among enterprises, so holdouts were three times as common at the smallest companies as at enterprises.